After her agent reports saving a schedule, the developer of a climbing gym's route-rotation planner searches her laptop for the file and finds nothing. With Claude Managed Agents (beta), file writes, bash commands and other tool calls execute inside the session's sandbox, which in her case is an Anthropic-managed cloud sandbox. Her application receives a stream of events, real-time updates sent as the agent works. Web search and web fetch are exceptions, because they run outside the sandbox, although under `limited` networking the environment's `allowed_hosts` list still applies to them. This Python SDK loop reads from `stream`, opened with `client.beta.sessions.events.stream(session.id)`, and shows the activity:

```python
for event in stream:
    match event.type:
        case "agent.message":
            for block in event.content:
                if block.type == "text":
                    print(block.text, end="")
        case "agent.tool_use":
            print(f"\n[Using tool: {event.name}]")
        case "session.status_idle":
            break
```